Before organizing Claude Cowork tasks into classic projects (dedicated workspaces for related tasks), a user should check that the desktop app is up to date, since an older release doesn't meet the requirement. The address claude.com/download serves both new downloads and updates. The app needed is Claude Desktop, and projects in Cowork call for its latest version.